# Questions about the in-app configuration window and plugin marketplaces in Claude Desktop on 3P

**Is the in-app window the only way to add a marketplace?**
No. A plugin marketplace, the `marketplace.json` catalog that lists an organization's Claude plugins, is added wherever the configuration for Claude Desktop on 3P is managed. Besides the in-app configuration window, that can be the Enterprise Admin Console, or an `allowedPluginMarketplaces` entry that MDM or a bootstrap server delivers.

**How do I create an entry in the window?**
Open **Plugins** and click **Add marketplace**. Then pick **Blank**, **GitHub repo**, **Git URL**, or **Marketplace URL**. The form validates what you enter and exports the encoded JSON for you.

**Does the form check the marketplace, or only my entry?**
The form validates the entry. To check the marketplace itself, click **Validate** in the entry, a button that exists in Claude Desktop 20.3155.0 or later.

**Will clicking Validate install plugins?**
It won't. Claude Desktop fetches the marketplace without installing anything.

**What does Validate report?**
It gives three kinds of findings: the reason the marketplace can't load, the plugins that Claude Desktop would leave out, and the per-plugin levels that have no effect.

**What does `syncRef` do in the window?**
It applies to a pinned git source, meaning one whose `ref` is a full commit SHA. In Claude Desktop 20.24353.0 or later, the window looks in the branch or tag named by `syncRef` for a newer commit. Setting or changing the field has no bearing on the version that devices get.